`client.organization.telemetry_destinations` manages an organization's telemetry destinations in the Anthropic Python SDK. `create(**params)` sends POST /v1/organizations/telemetry_destinations. `retrieve(destination_id)` sends GET /v1/organizations/telemetry_destinations/{destination_id}, and `update(destination_id, **params)` sends POST to that path. These three return a `TelemetryDestination`. `list(**params)` sends GET /v1/organizations/telemetry_destinations and returns `SyncPageCursor[TelemetryDestination]`. `delete(destination_id)` sends DELETE /v1/organizations/telemetry_destinations/{destination_id} and returns `DeletedTelemetryDestination`.

```python
destination = client.organization.telemetry_destinations.create(**params)
destination = client.organization.telemetry_destinations.retrieve(destination_id)
destination = client.organization.telemetry_destinations.update(destination_id, **params)
destinations = client.organization.telemetry_destinations.list()
deleted = client.organization.telemetry_destinations.delete(destination_id)
```